**How is a middle school English lesson laid out by Anthropic's `k12-lesson-plan-creation` skill, and how does it begin and end?**

Grades 6–8 form the band called "Literary and Rhetorical Analysis." Its typical English language arts arc, which the skill scales to the teacher's request, runs Launch → Close Reading → Structured Discussion → Vocabulary & Craft → Writing Task → Formative Check. The first and last phases are linked. The Launch poses a compelling question, and students respond in a brief quick-write that they do not share. The Formative Check sends them back to that quick-write and asks how their thinking has changed and what evidence they would cite now.